**Q: Slack × Claude Managed Agents quickstart bridge: how to keep one conversation going within a Slack thread?**

Reuse the session. The `skill.md` for the bridge (`managed-agents/slack` in anthropics/claude-quickstarts) says to cache a `thread_ts → session_id` mapping and send follow-up messages via `sessions.events.send` instead of calling `sessions.create`. The `thread_ts` field comes in the payload that Slack sends to `/slack/events` on an @mention, alongside `channel`, `ts`, `user` and `text`, and `session_id` is the ID of the Managed Agents session started for that thread. You have to add this cache yourself. As shipped, the bridge has no database and no mapping table, and every @mention starts a fresh session with no memory across turns.